One open stream covers a Claude Managed Agents (beta) multiagent session, however many subagents the coordinator has delegated to. A subagent may be waiting for a custom tool result, or for approval of a tool call whose permission is `always_ask` or is `auto` without a determination. The client does not have to follow that subagent's thread to notice, because the platform cross-posts the request to the primary thread and marks its origin with `session_thread_id`.